`paused_reason` on a Managed Agents deployment object (beta Claude API) explains why the deployment is paused. It is non-null exactly when `status` is `paused` and null otherwise. A `type` of `manual` means the caller invoked the pause endpoint on the deployment. A `type` of `error` means a scheduled fire recorded a failed run whose error auto-pauses the deployment, and the nested `error` object holds that error, such as `environment_archived_error` when the deployment's environment was archived.

```json
"paused_reason": {
  "type": "error",
  "error": {"type": "environment_archived_error"}
}
```